The `doctor` skill in the incident.io plugin for Claude reviews the health of an organisation's incident.io agent estate, meaning its plugins, skills and connections. It says what to fix. The skill does not fix anything itself, so its result is a statement of what needs repair rather than a change to the setup.